**Runners: how Claude Code self-hosted environments execute sessions**

Claude Code self-hosted environments, which Anthropic announced as a public beta on August 6, 2026, run Claude Code sessions on an organization's own infrastructure. The basic unit of the design is the runner. A runner is a long-lived process that picks up sessions and starts a Claude Code process for each one. An organization using a self-hosted environment deploys a set of these runners.

Two modes determine how many runners exist at a given moment. Fixed mode is the case in which the organization keeps a set number of runners running, and sessions are distributed across that group. On-demand mode adds a component called the orchestrator. The orchestrator watches for queued sessions, starts a runner as sessions arrive, and stops runners when work finishes. The result is that capacity tracks demand, whereas in fixed mode the number of runners stays at the level the organization set.

The relationship between runners and sessions is not necessarily one to one, because a single runner can serve more than one session. Separation comes from the checkout, meaning the session's copy of the repository: each session runs in its own checkout. According to Anthropic, this keeps work isolated between developers and accounts.